A `self_hosted` environment is what you create on a self-hosted Claude Managed Agents server, the Managed Agents server that you run yourself. It takes the place of a cloud environment, which only the hosted service offers: a request to create one on your server gets a `400` error. After you create the `self_hosted` environment, deploy workers for it. Workers are the processes that poll the environment for work.